So that a new Privacy Impact Assessment looks like the team's other assessments, its structure should come from the team's own reference document, the seed PIA, whose structure is saved in the config file `~/.claude/plugins/config/claude-for-legal/privacy-legal/CLAUDE.md`. A default template is the fallback when nothing was saved. At the top goes a work-product header taken from that file's `## Outputs` section, which varies with the user's role. These are the instructions that the pia-generation skill, in the privacy-legal plugin of Anthropic's claude-for-legal repository, gives Claude.